Marta maintains a billing service. On a typical morning she has five related chores, opens five separate sessions, and pastes the same background into each.

Projects in Claude Code fits this pattern. The feature is in public beta on Pro, Max, Ultra, Team, and Enterprise plans. A project is one ongoing conversation where Claude coordinates a stream of related work. Marta tells Claude what needs doing, and Claude starts a thread for each task. A thread is a separate session that does one piece of work.

Her five chores then run as parallel cloud sessions that share repositories, instructions, and memory, so the background no longer has to be repeated. A thread runs in the cloud unless she lets Claude run it on her computer. She should expect a project to use her plan faster than a single session does.